# Style guide: dashboard labels for Claude API errors across languages

Our services use the Claude Python, TypeScript, and C# SDKs. Dashboards label failures by HTTP status, because class names vary by language.

**Rule 1: do not derive C# names mechanically.** Turning `XError` into `AnthropicXException` fails for credentials and permissions. A 401 is `AuthenticationError` in Python and TypeScript but `AnthropicUnauthorizedException` in C#. A 403 is `PermissionDeniedError` in those two languages but `AnthropicForbiddenException` in C#. For 422, map `UnprocessableEntityError` to `AnthropicUnprocessableEntityException`.

**Rule 2: use these pairs for the other statuses** (Python/TypeScript name, then C#).

- 400: `BadRequestError`, `AnthropicBadRequestException`
- 404: `NotFoundError`, `AnthropicNotFoundException`
- 409: `ConflictError`, `AnthropicConflictException`
- 413: `ContentTooLargeError`, `AnthropicContentTooLargeException`
- 429: `RateLimitError`, `AnthropicRateLimitException`
- 504: `GatewayTimeoutError`, `AnthropicGatewayTimeoutException`
- 529: `OverloadedError`, `AnthropicOverloadedException`

**Rule 3: give C# roll-up panels their own classes.** In `Anthropic.Exceptions`, `Anthropic4xxException` feeds the 4xx panel and `Anthropic5xxException` feeds the 5xx panel, including 500, 504, and 529. `AnthropicApiException` feeds the total of all error responses. For a status with no class, such as 402, catch `Anthropic4xxException` and label it from `StatusCode`.

**Rule 4: tag every 413 with its endpoint.** The `request_too_large` threshold differs by endpoint on the first-party Claude API. It is 128 MB for Messages and for Token Counting, 256 MB for the Batch API, and 500 MB for the Files API. Those figures are not stated for other platforms. On the first-party API, the 413 comes from Cloudflare, ahead of the API servers.